At most 100 repositories are listed in the `repos` and `repo_ids` arrays of a `github_access` entry, so a Claude Code agent proxy profile with a larger read-write grant for one GitHub App installation is only partly enumerated in its Compliance API `ccr_agent_proxy_profile_created` activity. Counting array items would understate such a grant. The total of readable and writable repositories, omitted ones included, is in `repo_count`, and the flag signaling that some granted repositories were left out is `repos_truncated`.